**400 on `user.message`, though I thought events could be queued at any time**

*My Claude Managed Agents session hit its budget, and now sending a message fails. Aren't user messages always queued server-side?*

Queuing is the normal behavior, but a session at its budget cap is an exception. There it takes only settle events, a fixed set of four types:

- `user.tool_confirmation`
- `user.tool_result`
- `user.custom_tool_result`
- `user.interrupt`

Any event that would start new work is rejected with a 400, and `user.message` falls in that group. The error names the list of accepted types. To get the session working again, change its budget to a value above the consumed list cost or remove the budget.